Microsoft Foundry (hosted on Azure) supports the progress updates beta on three models through the Messages API: Claude Opus 5.5, Claude Sonnet 5.6 and Claude Sonnet 5.5. Progress updates are short notes that Claude writes between tool calls for the person watching an agent. The list is shorter than the one for Microsoft Foundry (hosted on Anthropic), which has nine models. Claude Opus 5.6 and the Claude Fable and Claude Mythos models aren't listed for the Azure-hosted option.